Inside a Message Batch object from Claude's Message Batches API, `request_counts` holds five numeric fields: `processing`, `succeeded`, `errored`, `canceled` and `expired`. Together they break down the state of the batch's Messages requests. When a batch containing two requests has just been created, both are counted under `processing`, and the remaining four fields are zero:

```json
"request_counts": {
  "processing": 2,
  "succeeded": 0,
  "errored": 0,
  "canceled": 0,
  "expired": 0
}
```